**The MCP server I want my agent to use needs a login. Where do its credentials go in Claude Managed Agents?**

They go in a vault. Vaults in Claude Managed Agents store the credentials that Model Context Protocol (MCP) servers require for authentication. If the MCP server uses OAuth, store its tokens in an `mcp_oauth` vault credential.

A self-hosted Claude Managed Agents server needs two things to store and refresh those tokens. It must have an encryption key or a secret manager, or it refuses the credential; the Kubernetes and Docker Compose installs set the encryption key. The token endpoint's exact hostname must also be in `mcp.allowed_hostnames`. Without that entry, the server can't refresh the access token, and the agent loses access when the token expires.